The email about a failed bucket check in Enterprise Frontier Safeguards (beta) usually goes to the organization members who can manage encryption keys. Anthropic usually sends it when a check of a customer-owned bucket fails, including a **Draining** bucket (one that a workspace used before and none uses now). On Claude Models on Google Cloud (Anthropic managed) and on Claude Platform on AWS, the usual recipient is instead the person who completed the organization's setup.